# Code Review: the `loop` Function in the Evaluator-Optimizer Recipe

This review covers the controller of the Claude Cookbook evaluator-optimizer recipe (Python, December 2024), where one LLM call generates and another evaluates. `loop` is one of three functions, alongside `generate` and `evaluate`. Those two rely on helpers from `from util import extract_xml, llm_call`: `llm_call` prompts the model, and `extract_xml` reads a named XML tag from the reply.

```python
def loop(task: str, evaluator_prompt: str, generator_prompt: str) -> tuple[str, list[dict]]:
    """Keep generating and evaluating until requirements are met."""
    memory = []
    chain_of_thought = []

    thoughts, result = generate(generator_prompt, task)
    memory.append(result)
    chain_of_thought.append({"thoughts": thoughts, "result": result})

    while True:
        evaluation, feedback = evaluate(evaluator_prompt, result, task)
        if evaluation == "PASS":
            return result, chain_of_thought

        context = "\n".join(
            ["Previous attempts:", *[f"- {m}" for m in memory], f"\nFeedback: {feedback}"]
        )

        thoughts, result = generate(generator_prompt, task, context)
        memory.append(result)
        chain_of_thought.append({"thoughts": thoughts, "result": result})
```

**First attempt.** The initial `generate` call happens before the `while` statement and passes no context.

**Exit condition.** The only `return` runs when `evaluation == "PASS"`. Every other verdict leads to another generation.

**No iteration limit.** Nothing counts the rounds. The function continues until the evaluator outputs PASS, so anyone who needs a bounded run has to add that limit.

**Two lists with separate jobs.** `memory` holds each generated result and exists to be shown to the generator again. `chain_of_thought` holds one dict per attempt, with keys `"thoughts"` and `"result"`, and goes back to the caller beside the final result.

**Retry context.** All earlier attempts are listed under `Previous attempts:`, each prefixed with `- `. Only the most recent feedback follows them, because `feedback` is overwritten on each pass. Since every attempt stays in `memory`, the context gets longer with each round.